**What `2026-10-21` and `managed-agents-2026-04-01` are in a Bedrock memory request**

The values `2026-10-21` and `managed-agents-2026-04-01` appear in the documented example request for Retrieve a Memory, the beta Claude API endpoint on Amazon Bedrock that returns one memory (a text document) from a memory store:

```
anthropic-version: 2026-10-21
anthropic-beta: managed-agents-2026-04-01
```

The date-only value is the string sent in `anthropic-version`. The other belongs to `anthropic-beta`, a header typed as an array of `AnthropicBeta`. The endpoint marks both headers as optional.